The client behavior rules of SEP-2243, the Model Context Protocol (MCP) proposal for Streamable HTTP headers (created 2026-02-04, Final), list what a client MUST do when it constructs a `tools/call` request via HTTP transport:

1. Extract standard header values from the body, such as `method`, `params.name` or `params.uri`.
2. Append `Mcp-Method` and, if applicable, `Mcp-Name`.
3. Inspect the tool's `inputSchema` for properties marked `x-mcp-header` and extract each value.
4. Encode those values by the value encoding rules.
5. Append an `Mcp-Param-{Name}: {Value}` header.

Protocol changes after finalization are covered by the current MCP specification.